# Worked example: a deleted credential in a Claude Tag channel

An Owner learns that Claude Tag, the Claude app in Slack, has lost access to a service in `#deploys`. The credential used Claude's own identity and lived in the channel's access bundle, the collection of credentials and plugins Claude uses there. A group of channel managers, members delegated to set up the channel, is assigned to it.

**Step 1: pick the right record.** She first opens the **Activity** page at `claude.ai/admin-settings/claude-tag/audit` and finds nothing relevant. That page lists scheduled work, memory, and network events only. Channel manager activity goes to the organization's audit log, so she reads that through the Compliance API.

**Step 2: read the entry.** The log covers each credential a manager creates, updates, rotates, or deletes. She finds a deletion that names the Slack workspace, the channel, and the roles that granted the permission. The role shows the change came from a channel manager and not an Owner. The entry contains no secret, since secrets are never logged.

**Step 3: restore access.** Managers can delete this kind of credential but can't add one, so an Owner or a Claude Tag admin must add it back. Those same two roles are the ones that create bundles and bind them to scopes. Pairing workspaces, editing channel name patterns, and changing which channels Claude can search remain Owner-only.

**Step 4: end the delegation.** She decides to manage the channel herself. On the channel's page she selects **Add managers**, finds the group at the top with a check mark, and selects it to remove it. Its members keep their access levels and other custom roles, and the manager cards disappear from their Configure page.